The multisession pattern, which belongs to the memory tool on Claude Platform, addresses agents whose work stretches over more than one session. It gives a concrete approach to a design goal for such agents: build the state artifacts, the records that capture the agent's state, so that context recovery is fast at the start of each new session. Anthropic's engineering article "Effective harnesses for long-running agents" is related reading.